Amara maintains a tutoring bot whose sessions run for hours, and she has turned on automatic summarizing of earlier turns. Her history-building code copies only text and tool calls from each response, so she wonders where the summary goes.

The feature is compaction on the Claude API, which distills the context window into a summary. When compaction fires, the response content includes a block of type `compaction`, and its `content` is the summary that replaces prior turns. Her filter would skip that block. The Python agent loop in the Claude Cookbook context engineering notebook keeps it in the conversation history as part of the assistant message:

```python
for block in response.content:
    if block.type == "compaction":
        serialized.append({"type": "compaction", "content": block.content})

messages.append({"role": "assistant", "content": serialized})
```

The `serialized` list also collects the response's other blocks. Amara can log `block.content` as well to read the summary that was produced.